# Worked example: from request to calendar with the campaign-plan skill

This illustration follows a hypothetical marketer using the campaign-plan skill from Anthropic's Marketing plugin. She could simply ask to plan, design, or build a marketing campaign, but she runs the command, whose argument hint is `<campaign objective or product>`:

```
/campaign-plan generate leads
```

**Inputs.** Her request supplies a goal but no audience or timeline. The skill tells Claude to ask for missing inputs before proceeding, so the target audience and the timeline, with any fixed dates, are the gaps to fill. She answers with mid-market SaaS companies in North America and six weeks. Differentiators, brand guidelines, and past campaign performance remain optional.

**Objective.** The skill's five-part framework runs Objective, Audience, Message, Channel, Measure, with success defined before anything else. It calls for a SMART objective (Specific, Measurable, Achievable, Relevant, Time-bound), and its own example matches her case: "Generate 200 marketing qualified leads from mid-market SaaS companies in North America within 6 weeks of campaign launch."

**Channels.** Candidates come from three groups. Owned channels are the blog, email, website, and social media profiles. Earned channels are PR, influencer partnerships, guest posts, and community engagement. Paid channels are search ads, social ads, display, sponsored content, and events.

**Calendar.** The calendar is week-by-week, or day-by-day for short campaigns, and shows milestones, deadlines, and dependencies. These two rows are illustrative, in the skill's table format:

| Week | Content Piece | Channel | Owner/Notes | Status |
|---|---|---|---|---|
| 1 | Landing page | Website | Must be live before paid ads launch | Not started |
| 2 | Ad creative | Search ads | Depends on landing page | Not started |